**Q: Checking before I write this: PagerDuty uses different API paths for business service dependencies and technical service dependencies, yes?**

Yes, there are two paths, both under `/service_dependencies`. The endpoint reference of the pagerduty-api skill, in the PagerDuty plugin of Anthropic's claude-tag-plugins repository, lists them as follows:

```
GET /service_dependencies/business_services/{id}
GET /service_dependencies/technical_services/{id}
```

The first returns the dependencies of a business service, and the second returns the dependencies of a technical service. Choose the path by the kind of service you are asking about, and put that service's ID in `{id}`.